**Curious: why do results in Anthropic's async-tools sample contain `&lt;` and a header line? Can I strip that?**

Keep both. Real output from an async tool (a slow Messages API tool call whose result you send to Claude later) is untrusted text. The Python sample therefore says where the text came from and escapes its angle brackets:

```python
return f"Output of the tests of {package}:\n" + output.replace("<", "&lt;").replace(">", "&gt;")
```

For the `api` package, the result starts with "Output of the tests of api:". Apply the same escaping to any error message that quotes the output, such as an exception containing log lines. The header has a second use: naming the work in the result can help Claude tell calls apart.